**The log line to read before editing the host list**

An operator at a language-tutoring company is preparing workload authorization grants (beta) on self-hosted Claude Managed Agents, so that tutoring agents get their own OAuth tokens. He was told to test whether the standard steps fit his server, listed agents through the API, and found nothing in the logs.

He is looking for that call's `/v1/agents` `request` line in a server's `info`-level log. There are three outcomes:

- **Line missing, or status other than `200`:** fix the call or the log level, and try again.
- **Status `200` and no `workspace` field:** continue to allowing hosts.
- **A `workspace` field is present:** stop, because the standard steps can open other hosts. Follow the rules for `config.mcp.allowed_hostnames` in the documentation in the release's archive.

A missing line is not permission to proceed.